**Q: Writing fake JSON from scratch for my agent-sdk-workshop breakout sounds tedious. Is there a shortcut, or do I have to type it all out?**

There is a shortcut. The fastest path in Anthropic's agent-sdk-workshop repository is to copy the mock data from the existing breakout (use-case agent) that is closest to yours and edit it. If customer-support is the nearest match and your breakout is called `my-agent`, run:

```bash
cp 02-breakouts/customer-support/data/*.json 02-breakouts/my-agent/data/
```

The copied files are only a starting point, so tailor their content to your own scenario afterward. While editing, make sure your edge case, the situation where the obvious move is wrong, is encoded in the data where the agent can find it.